**Can I upload only the skill I edited, or rename the plugin in a new version?**

*The plugin already exists in our Claude Enterprise org, so I figured the manifest could be skipped. I'd also like to give it a new `name` while I'm there.*

Neither plan fits the rules of Create Plugin Version (`POST /v1/organizations/plugins/{plugin_id}/versions`) in the Claude Plugins API. Every version upload must include the Plugin's manifest, the file at `.claude-plugin/plugin.json`, whether you send individual `files[]` parts or one `.zip` or `.plugin` archive. The `name` inside that manifest must also equal the existing Plugin's `name`, so a version upload can't carry a different one. Include the manifest and keep its `name` matching.